While reviewing a teammate's pull request, Mei notices that one script fetching the company's Claude spending sends a version header and another sends none. She wonders whether the second script is broken.

Both scripts call the legacy Claude Enterprise cost report, `GET /v1/organizations/analytics/cost_report`, which needs a Claude Enterprise plan and an API key with the `read:analytics` scope. On this endpoint the `anthropic-version` header is optional, so leaving it out is not an error. Anthropic's curl example does send it, with the value `2026-10-21`:

```bash
curl -G https://api.anthropic.com/v1/organizations/analytics/cost_report \
    -H 'anthropic-version: 2026-10-21' \
    -H "Authorization: Bearer $ANTHROPIC_API_KEY" \
    -d 'starting_at=2026-09-01T00:00:00Z'
```

To make the two scripts match, Mei can add `anthropic-version: 2026-10-21` to the second. New integrations should call `GET /v1/organizations/analytics/cost` in the Usage and Cost Analytics API.